Writing a feature on a single medicine, a health journalist wants its whole background in one place: how it was developed, what harmful effects have been recorded, and which steps it has reached with regulators.

The AdisInsight connector for Claude gives access to detailed drug profiles that include those three things. Development history covers how the drug has progressed over time. Adverse events are the unwanted medical occurrences associated with it. Regulatory milestones are the key points it has reached with the authorities that oversee medicines.

The journalist adds the connector through the "Add to Claude" link on its Claude marketplace listing and can then access the profile of the drug he is writing about. The profiles come from the pharmaceutical drug and clinical trial intelligence database powered by Springer Nature, and the connector's tools include `get_drug`.